**`tests/lib/streaming/`**

`tests/lib/streaming/` holds the fixture-based streaming tests of the Anthropic SDK for Python. These tests replay recorded responses from `fixtures/`. The CLAUDE.md contributor guide of the anthropic-sdk-python repository says that streaming cases are added here, and it tells contributors not to start a new test file for them. The directory sits under `tests/lib/`, which is hand-written and never touched by the SDK's code generator.

```text
tests/lib/streaming/
fixtures/
```